**Q: My skill uses a `!` command to inject output and takes `$ARGUMENTS`. What happens to those when I include it in `REVIEW.md`?**

Neither one is processed. Claude Code's Code Review doesn't run `!` commands in an included `SKILL.md`. It replaces the entire line or block that holds the command with a placeholder, so any other text on that line is lost too. `$ARGUMENTS` and other substitutions are left exactly as written.

To make the skill useful in reviews, write out the content that the command would have supplied and put fixed text where the substitutions were. Those edits also alter the skill's behavior in Claude Code, so if your team depends on them, copy the guidance into a file beside `REVIEW.md` and include that. Both kinds of include require a protected branch.